**Q: Scan finished. Where did the Claude Security plugin put the results, and which file do I open?**

After a scan in your session, look in the folder where you started Claude Code for a timestamped directory named `CLAUDE-SECURITY-<timestamp>/`.

Open `CLAUDE-SECURITY-RESULTS.md` to read the report. It gives each finding an ID, such as `F1`, along with its impact, exploit scenario, severity, confidence, and recommendation.

If you want to process the findings with a script, use `CLAUDE-SECURITY-RESULTS.jsonl`. It holds the same findings in machine-readable form, with one JSON object per line. The finding IDs are handy later: you can ask for a patch in plain language with a request such as "fix finding F3".